Diego maintains an open source recipe planner and receives pull requests at all hours. He wants contributors to see security feedback beside the code they changed, ideally before he wakes up and starts reading.

The Claude Code security review GitHub action works this way after it has been installed and configured for the repository. It triggers automatically when a new pull request is opened, with no manual step from Diego. It reviews the code changes for security vulnerabilities and then posts inline comments on the pull request, giving the concerns it identified and the fixes it recommends.

Installation and configuration instructions are at https://github.com/anthropics/claude-code-security-review. Diego should still read each contribution himself: automated security reviews help identify many common vulnerabilities, but they complement manual code review and do not replace it.